In her first week on a platform team, a new hire needs to learn what the team monitors, which services are tied together and what is currently going wrong. She has a New Relic login and no map of the place. The New Relic connector for Claude covers both halves of her question. For orientation, Claude can find entities, dashboards and related services in New Relic. For the current state of things, Claude can review alert policies, open issues and incidents. She might ask Claude to find the dashboard for a service she has been assigned, then the services related to it, and then the open issues. The connector is read-only, so it does not change any alert policy that she reviews.